# How to run one tool in version 2 of the MCP Inspector

The MCP Inspector is the browser-based testing interface included with the Python MCP SDK. These steps apply to version 2, the version that `mcp dev` now starts.

**1. Check Node.js.** Version 2 of the inspector requires Node.js 22.19 or later.

**2. Activate the Python environment.** Look in your project's README for the exact command, and run it before you launch the inspector.

**3. Launch the inspector.** Give `mcp dev` the name of your server file, which is `mcp_server.py` in this example, and then open the local URL that it gives you in a browser.

```bash
mcp dev mcp_server.py
```

**4. Start the server.** Find your server's card and turn on its switch. This action starts the MCP server and connects the inspector to it. Instructions written for version 1 tell you to click a "Connect" button on the left side, and the switch takes that button's place.

**5. Pick a tool.** Go to the Tools section and select the tool you want, which opens its testing interface.

**6. Supply the inputs and run it.** Fill in the required parameters and click "Execute Tool".

**7. Read the result.** The inspector displays what came back, including any returned content or success messages. In the example server from the Claude Academy course "Building with the Claude API", the tool `read_doc_contents` reads a document by its ID. Running it with the ID "deposition.md" shows "Success" along with the text of that document.